**Why a hand-written request gets a 406**

Mei, a QA engineer, is poking at a colleague's local tool server from the command line. Her JSON body looks right and she set `Content-Type`, yet every request comes back `406 Not Acceptable`.

The server is an MCP server, a program that gives Claude tools it can call. It is written in JavaScript with the MCP TypeScript SDK and uses the Streamable HTTP transport, where each MCP message arrives as a POST to `/mcp`. It requires the header `Accept: application/json, text/event-stream` alongside `Content-Type: application/json`, and it answers `406 Not Acceptable` when `Accept` is missing. Mei adds the header:

```bash
curl -sS -X POST http://localhost:3000/mcp \
  -H 'Content-Type: application/json' \
  -H 'Accept: application/json, text/event-stream' \
  -d '{"jsonrpc":"2.0","id":2,"method":"tools/list","params":{}}'
```

Her other POSTs to this endpoint, including `tools/call` requests that run a tool, need the same two headers.